Tomás, the identity administrator at a manufacturing company, has been asked to let engineers use their work accounts to log in to Claude Desktop on third-party (3P), which reaches models through an LLM gateway. He has registered many web applications and is about to choose the same type out of habit.

For Claude Desktop gateway single sign-on, the application should be a public/native client. In Okta he picks **Native Application**; in Entra ID he uses the **Mobile and desktop applications** platform. Claude Desktop is a public PKCE client and sends no client secret, while a confidential (Web) client expects one, a mismatch that usually lies behind `Token exchange failed (HTTP 401)`.

The choice matters at creation time because the application type generally can't be changed afterwards, and a wrongly typed application may have to be replaced with a new one. Google Workspace has its own single sign-on prerequisites to check.